`agent_model_required` is the error that Claude Managed Agents returns, with status 400, when a session create request uses `agent_with_overrides` and sets `model: null`. The `agent_with_overrides` form changes an agent's configuration for one session, and `null` normally clears a field there. The `model` field is an exception and can never be cleared. It can be omitted, which inherits the agent's model, or set to a replacement value.